**October 23 in Anthropic's Claude changelog**

October 23 is the date from which Anthropic's Claude changelog counts general availability for the experience that combines chat with Claude Cowork. That experience is called unified Claude. The date marks general availability only. The changelog mentions it while reporting a separate change, in which eligible existing Claude Enterprise organizations received unified Claude by default if their admins had not already switched it on or off.